A chief risk officer learns that her firm's AI agents, now working in several teams, are about to be rolled out company-wide. She wants to know what work they would take on at that size and what oversight should come with it.

Phase 3 of the roadmap in Anthropic's financial services guide to building autonomous AI agents is about scaling across the enterprise. It recommends deploying agent networks that enable complex workflows, and it names automated compliance checks and continuous portfolio rebalancing as examples.

The same phase calls for proper governance. The guide says to align with model risk guidelines like SR 11-7, and its instructions are brief: "Document everything. Make decisions auditable." Her oversight plan would therefore pair the wider deployment with full documentation and agent decisions that can be audited.